**Saw `member_chat_api_keys_enabled` in our Claude compliance activities. Is that about admin API keys being created?**

No. The type `member_chat_api_keys_enabled` records a change to the organization setting that lets members save their own API keys for the sites that plugins use in their chats. Creating an admin API key is a different activity type, `admin_api_key_created`.

A related plugin entry is `plugin_listed_web_requests_enabled`. It records a change to the "Allow plugin-listed web requests" setting, which lets plugins make the web requests they list.

Both plugin-related types show up in the `updates` array of a `ClaudeOrganizationSettingsUpdated` activity returned by the Compliance API's `GET /v1/compliance/activities`. Their `current_value` and `previous_value` fields are optional and hold a boolean or null.